A laundry-pickup service has a Ruby booking flow that asks Claude to interpret customers' free-text instructions. To see those calls in the team's observability platform, a developer has started writing a wrapper that notes a start time, makes the call and logs the result.

The Anthropic Ruby SDK already supports tracing through OpenTelemetry. A span is the trace record of one operation, and a tracer provider is the OpenTelemetry component that an application registers to produce traces. When the application registers a tracer provider, the SDK emits a span for each request that it sends.

The developer's task is therefore to register an OpenTelemetry tracer provider in the booking app and arrange for the spans to be sent to the observability platform. The registration is the condition for tracing, so it is the first thing to check if Claude spans are missing.